Not every audit ends with code to write. Consider a team that replays its captured conversations against Claude Mythos 5.2 on the Claude API, a model whose preserved thinking requires each thinking block to match the conversation that produced it. Most turns send thinking back, and nothing is dropped. The harness can stay as it is, and the correct finding, a success in its own right, is "No changes recommended."